**Four mistaken beliefs about preserved thinking on Claude, corrected**

Preserved thinking determines whether a Claude model can use a thinking block that your code sends back from an earlier turn. These assumptions about its reach turn up in planning meetings.

**"Bedrock is Bedrock."** There are two offerings with different coverage in the Messages API. Amazon Bedrock has four models: Claude Fable 5.1, Claude Opus 5.5, Claude Sonnet 5.5, and Claude Haiku 5.5. Amazon Bedrock (bedrock-runtime) has nine, adding Claude Fable 5.2, Claude Mythos 5.2, Claude Mythos 5.1, Claude Opus 5.6, and Claude Sonnet 5.6.

**"Any AWS route works for Claude Mythos."** Of the three, only Amazon Bedrock (bedrock-runtime) lists preserved thinking for Claude Mythos 5.2 and Claude Mythos 5.1. Amazon Bedrock and Claude Platform on AWS do not. Outside AWS, the two models are listed on the Claude API, both Claude Models on Google Cloud offerings, and Microsoft Foundry (hosted on Anthropic), but not on Microsoft Foundry (hosted on Azure).

**"A platform with all nine models also covers Managed Agents."** Amazon Bedrock (bedrock-runtime) is a counterexample, since neither Bedrock offering lists the feature for Managed Agents. The platforms that list it for both APIs are Claude Platform on AWS, the Claude API, and Claude Models on Google Cloud (Anthropic managed).

**"Claude Opus 5 is outside all of this."** It is true that Claude Opus 5 is not listed with preserved thinking. One related rule still reaches it: in a request to Claude Opus 5, the API can drop a thinking block produced by another account that is no longer in good standing.